Priya runs platform engineering at a software vendor. One team calls Claude at `api.anthropic.com`, another works through AWS, and a third through Google Cloud. She expects to maintain three unrelated scripts for registering an encryption key.

One body template can serve all three. The Claude API's beta Create External Key endpoint (`POST /v1/organizations/external_keys`) creates an external key config, an organization-owned record of a KMS key that workspaces attach to for encrypting their data. Anthropic's sample requests send identical JSON on every route:

```json
{
  "provider_config": {
    "kms_arn": "arn:aws:kms:us-east-1:111122223333:key/abcd1234-5678-90ab-cdef-000011112222",
    "type": "aws"
  },
  "user_profile_id": "uprof_01SDCCSbTxrXDpWc1phhtcfK"
}
```

The URL and the authentication and workspace headers are what change. `api.anthropic.com` takes `Authorization: Bearer $ANTHROPIC_API_KEY`. Claude Platform on AWS uses SigV4 signing, `x-amz-security-token` and `anthropic-workspace-id`. Google Cloud (Anthropic managed) takes a `gcloud` access token. The `user_profile_id` binding can't be changed later.